**Q: A colleague told me Anthropic's client-review skill flags allocation drift at a fixed 5% for every client. Is that how it works?**

Not quite. The client-review skill, in the meeting-prep-agent plugin of the anthropics/financial-services repository, ties the flag to the client's own Investment Policy Statement (IPS), which holds the target allocation, risk tolerance and constraints. Its instruction to Claude reads: "Flag any drift exceeding the IPS rebalancing threshold (typically 3-5%)." Drift is the gap between current and target allocation for an asset class. The 3-5% range is what the skill calls typical, while the number that decides the flag is the rebalancing threshold in that client's IPS.